**Q: I ran `ant auth login` for the knowledge-wiki quickstart, but there's an old `ANTHROPIC_API_KEY` still exported in my shell. The fresh login should override the old key, right?**

No, the key wins. The quickstart's skill.md, in anthropics/claude-quickstarts, warns against setting `ANTHROPIC_API_KEY` alongside an ant profile, because a stale exported key silently shadows the profile. The SDK takes the first credential in its chain, and the API key comes first, so the notebook would use your old key.

A key exported next to `ANTHROPIC_AUTH_TOKEN` also wins, though in that case the SDK logs a warning before using the key. To see which credential source won, run:

```bash
ant auth status
```

If you want the profile to be used, don't leave `ANTHROPIC_API_KEY` set.